**Q: Our tests already live in pytest, and our sample prompts sit in a file layout we made up years ago. Do I need to convert all that to evaluate our Claude feature?**

**A:** Keep what you have. An eval for a Claude app should fit the codebase it tests, not the other way around. You do not need to adopt an eval framework, restructure the repository, or express inputs in any particular schema. An eval needs only input examples, a way to run the app against each one, and a way to grade each output. The runner is usually a plain Python script, but a pytest suite or a CLI works too, so your existing setup is a suitable home.